**What is AWS Startup Advisor? I saw the name on claude.com and can't tell what kind of thing it is.**

AWS Startup Advisor is a plugin listed in the Claude marketplace on claude.com. Its listing sums it up in one sentence: it "puts an AWS Startups Solutions Architect in your coding assistant." The work the listing assigns to that role includes recommending and scaffolding an architecture, migrating from other providers, moving model calls to Amazon Bedrock and investigating production incidents. The listing also says the plugin answers eligibility questions about AWS Activate credits and finds startup offers you can use.